Priya opens Claude Code many times a day against a remote MCP server that rarely changes. Her office network drops now and then, so she wants Claude Code to refresh its saved entry for that server less often.

That saved entry belongs to the MCP discovery cache, which covers remote HTTP or SSE servers used before. The cache is off by default unless a gradual rollout has enabled it for the account, and `MCP_DISCOVERY_CACHE=1` turns it on. `MCP_DISCOVERY_CACHE_TTL_S` sets how many seconds an entry is used without a refresh, 900 by default.

```bash
export MCP_DISCOVERY_CACHE=1
export MCP_DISCOVERY_CACHE_TTL_S="3600"
claude
```

At a start where the entry is older than an hour, Claude Code still uses it and refreshes it in the background. Once the entry is older than `MCP_DISCOVERY_CACHE_MAX_STALE_S`, which defaults to 4 hours, Claude Code discards it. Claude Code also caps the TTL at that maximum age.